**Q: I'm new to this and a bit cautious. My understanding is that Claude checks with me before it starts sending my files to an app I've connected. Have I got that right?**

You have it right, with one detail to keep in mind. When transferring files with connectors, Claude asks you before it sends the first file to each connected app. The check is tied to the app: if you use two apps that support file transfers, Claude asks before the first file goes to one, and asks again before the first file goes to the other. The stated behavior covers that first file per app. This applies to directory connectors whose developers have added file support, which are the ones that file transfers work with.